Claude Code managed settings, the administrator policy for Claude Code, can limit file downloads from SSH sessions and Windows Subsystem for Linux (WSL) sessions when they are newly deployed to a device. The condition for this side effect is that users applied their Claude Desktop configuration locally. An administrator of Claude Desktop on third-party (3P) checks whether that case applies before deploying new managed settings to add a key or environment variable.